To find duplicate products, an online hardware store pastes its whole inventory export into one Claude Haiku 5.5 request. The export has grown, and the developer's estimator, which stores one set of rates per model, now guesses far too low.

Claude Haiku 5.5 needs two sets. No other model in Anthropic's price list has rates tied to prompt size. When a prompt is over 100,000 tokens, each of its five rates is five times higher. Prices are in USD per million tokens (MTok), and the cache columns refer to writing or reading a prompt prefix in the prompt cache.

| Prompt size | Base input | 5-minute write | 1-hour write | Hits and refreshes | Output |
| :-- | :-- | :-- | :-- | :-- | :-- |
| Up to 100,000 tokens | $0.10 | $0.125 | $0.20 | $0.01 | $0.50 |
| Over 100,000 tokens | $0.50 | $0.625 | $1 | $0.05 | $2.50 |

The estimator should check the prompt's token count first and then pick the row.